**Testing sandbox isolation beyond the network policy**

Confirming that sandboxes can't send data out takes more than reading the network policies of a Kubernetes deployment of self-hosted Claude Managed Agents. With certain network plugins, one kind of traffic gets around those policies and might carry data out of a sandbox. That traffic is pings, and verifying that they're blocked is one of the security checks for the 0.20.0 upgrade.